After tidying up access roles, an administrator for a ski-resort concierge bot waits a day, sees that Anthropic's check of the company's bucket passed, and moves to close the change ticket as "verified, nothing broken."

The pass supports a narrower claim than that. In Enterprise Frontier Safeguards (EFS), which is in beta, Anthropic checks a customer-owned bucket once a day while a workspace uses it or while it shows as **Draining** (used before, unused now). That daily check can succeed even though the bucket's IAM roles for Transcripts and Safety Cases are failing.

So the ticket can record that the daily check passed, but that result is no evidence about those roles. If the cleanup touched the IAM roles for Transcripts or Safety Cases, they still need attention of their own before the ticket closes.